After setting up a channel or updating a channel or workspace, the Claude Tag API (beta, for Claude Enterprise organizations) answers with the values stored at that level, never the inherited ones. Seeing what applies takes a separate `GET` request. Asking for inherited values on the write itself fails with a `400` error, and so does passing something other than a boolean on a read. The parameter behind both errors is `include_inherited`.